A hotel group uses Claude Enterprise across several brands, each with its own organization. A developer feeding the group's security event platform plans a separate poller for every brand and a script to merge the results.

One key can replace that arrangement. The Compliance API's Activity Feed, served at `GET /v1/compliance/activities`, holds recorded organization events, and the scope `read:compliance_activities` grants read access to it.

How much of the feed a Compliance Access Key sees depends on its coverage. In a Claude Enterprise tenant, the brands are linked organizations under one parent organization. A key with `read:compliance_activities` that covers the parent reads events for the parent itself and for all linked organizations. The developer therefore asks for a parent-level key with this scope, created under Centralized Management at admin.claude.com, and runs a single poller.